With two kept changes that cost nothing extra, one kept change that costs money (a trade) and one inconclusive "can't tell" change still in play, a measured latency search on a Claude API workload would test four sets. They are: everything off, the two free changes on, those two plus the trade, and those two plus the "can't tell" change. Any change whose effect was sized from logs stays out of this crossing. These sets are the search's combinations.